**Which plans get the new Claude in Chrome side panel?**

When Anthropic announced it, the new side panel was available on three plans: Ultra, Max, and Team. It was rolling out to the Pro plan at that point, which Anthropic listed separately from the plans where it was already available. The "new" panel is the version of the Claude in Chrome side panel that opens as a Claude Cowork session, saving conversations to your history and carrying your skills and connectors into the browser. Enterprise plans are handled differently: they begin with Claude in Chrome turned off, and an admin can enable it.